Metal, listed in the Claude marketplace, provides two document tools, `get_document` and `search_documents`. It also lists six tools that cover people, users and teams: `search_people` and `get_person` for people, `search_users` and `get_user` for users, and `list_teams` and `get_team` for teams. Metal's description names inspecting source documents and mapping contacts among its uses.